Sanjay is adding support to his HTTP MCP server for access tokens that are tied to the client that sends them. He wants to compare connections with and without that binding, and editing the server list file before every attempt is slowing him down.

The MCP Inspector TUI, the Inspector's terminal interface, has a switch for this. On the Auth tab, `x` toggles **Use DPoP** for the selected server, which sender-constrains its tokens with DPoP (RFC 9449). The toggle starts from the `oauth.dpop` setting in the server's entry.

Two limits shape his workflow. The change applies on the next connect, so with a live connection he presses `d` to disconnect and `c` to connect again. It also lasts for the current session only, because the catalog file isn't written. The next launch starts from `oauth.dpop` again.